The technology chief of a city benefits office runs software that was written decades ago, and residents depend on it every week. She has read vendor claims about AI-assisted rewrites, but she wants to hear from someone in a government seat who has done the work.

Anthropic's on-demand webinar "Best Practices for Government: IT Modernization with Claude" features such a person. Chris Tonjes, Chief Information Officer of the DC Department of Employment Services, is one of its featured speakers. The webinar lets viewers hear directly from a government technology leader on modernizing a legacy system with Claude, what was learned, and how peers can do it securely. Anthropic frames the session around government teams that run the services people count on, often on decades-old systems, which matches her situation. Because the webinar is on demand, she can watch it when her schedule allows.